**Q: If I back a skill's rule with a Claude Code hook, do I have to write the check twice?**

No. Claude Academy's example hook, `.claude/hooks/api-policy.sh`, reuses `scripts/check-endpoints.sh`, which the secure-api-review skill already names. In the example, an insurer's repo, it runs after each edit to an endpoint file in `claims-api/routes/`. The script fails when a field tagged pii in the OpenAPI schema reaches a log call or a raised error.

```bash
#!/bin/bash
file=$(jq -er '.tool_input.file_path') || {
  echo "API policy hook: jq is missing or failed, so this edit was not checked." >&2
  exit 2
}
case "$file" in
  */claims-api/routes/*.py) ;;
  *) exit 0 ;;
esac
cd "${file%/claims-api/routes/*}" || exit 2
if ! found=$("$CLAUDE_PROJECT_DIR"/scripts/check-endpoints.sh "${file#"$PWD"/}"); then
  echo "secure-api-review rule 4: a pii field reaches a log or an error message." >&2
  echo "$found" >&2
  exit 2
fi
```

The hook needs jq. When jq is missing or fails, Claude is told that the edit went unchecked.